**My colleague has `AnthropicInferenceAccess` and his API calls work fine. Shouldn't that get him into the Claude Console on Claude Platform on AWS too?**

Console access is a separate permission. Opening the Claude Console requires the `AssumeConsole` action, which is not among the actions of `AnthropicInferenceAccess`. There are three ways to get it:

- `AnthropicFullAccess` allows it through `aws-external-anthropic:*`.
- `AnthropicLimitedAccess` allows it only under a condition, described in that policy's entry in the AWS Managed Policy Reference.
- A custom policy can grant `aws-external-anthropic:AssumeConsole`.

`AssumeConsole` does not bind to a workspace ARN, so a statement scoped to one workspace does not grant it, and a role limited to a single workspace should not have it.